# Decision guide: Plugins or PluginMarketplaces in the Anthropic Go SDK

The Anthropic Go SDK offers two neighbouring beta services with similar names, and the object you need to touch decides which one applies.

**Is the object a plugin?** Choose `client.Beta.Organization.Plugins`, rooted at /v1/organizations/plugins. It offers New, Get, Update, List and Delete. A plugin's versions, installation settings and shares are reached through its Versions, InstallationSettings and Shares sub-resources.

**Is the object a plugin marketplace?** Choose `client.Beta.Organization.PluginMarketplaces`, rooted at /v1/organizations/plugin_marketplaces, and then pick by task:

- To read one marketplace, call `Get` with a `marketplaceID` and `anthropic.BetaOrganizationPluginMarketplaceGetParams`. It sends GET /v1/organizations/plugin_marketplaces/{marketplace_id}.
- To change one marketplace, call `Update` with a `marketplaceID` and `anthropic.BetaOrganizationPluginMarketplaceUpdateParams`. It sends POST to that same path. Both `Get` and `Update` return `*anthropic.BetaPluginMarketplace`.
- To enumerate marketplaces, call `List` with `anthropic.BetaOrganizationPluginMarketplaceListParams`. It sends GET to the root path and returns `*pagination.PageCursor[anthropic.BetaPluginMarketplace]`.
- To validate an archive, call `ValidateArchive` with `anthropic.BetaOrganizationPluginMarketplaceValidateArchiveParams`, which posts to /v1/organizations/plugin_marketplaces/validate_archive.
- To validate a repository, call `ValidateRepository` with `anthropic.BetaOrganizationPluginMarketplaceValidateRepositoryParams`, which posts to /v1/organizations/plugin_marketplaces/validate_repository.

Neither validation method has a marketplace ID argument, and each returns `*anthropic.BetaPluginMarketplaceValidationReport`.

**Do you need to create or delete a marketplace?** `PluginMarketplaces` cannot do either. Those five methods are its full set, and New and Delete, which the Plugins service has, are absent from it.